`BetaBase64PDFBlockParam` cannot be imported from `anthropic.types.beta` on the `anthropic` Python SDK 1.x, because the name was removed. Its replacement sits in the same module and is called `BetaRequestDocumentBlockParam`. The change is a pure rename to an identical type, and it has to be made in the import line and at every place that refers to the old name.

```python
# 0.x
from anthropic.types.beta import BetaBase64PDFBlockParam

# 1.x
from anthropic.types.beta import BetaRequestDocumentBlockParam
```